**First time doing this. What can I run to confirm GKE is really serving the new sandbox API before I touch anything else in the self-hosted Claude Managed Agents migration?**

Ask the cluster for all four Agent Sandbox resource types, with `v1beta1` written into each name:

```bash
kubectl -n cma get sandboxes.v1beta1.agents.x-k8s.io,sandboxclaims.v1beta1.extensions.agents.x-k8s.io,sandboxtemplates.v1beta1.extensions.agents.x-k8s.io,sandboxwarmpools.v1beta1.extensions.agents.x-k8s.io
```

Run it once the cluster is on GKE 1.36.3-gke.1767000 or a later 1.36 version. As soon as the command returns no error, go on with the rest of the move. A `conversion webhook` error in the first few minutes means you should retry. Move on promptly after a clean result, because sandboxes can stop working from the cluster upgrade until the move ends.